**The Stock block of the claude-for-manufacturing geometry estimate**

The Stock block in the claude-for-manufacturing plugin's geometry estimate contract has two required fields: `material`, as the drawing states it, and `source_ref`. Three others degrade and may be null: `form` (bar, plate, round, casting), `size` with units, and `fit_check`. The `fit_check` object holds `part_envelope`, `cleanup_allowance` with its unit and where it came from, a boolean `fits`, and a `flag` saying what does not fit or what fits only without cleanup. The worked example begins:

```yaml
stock:
  material: "4140 alloy steel bar, 2.5 in dia, MS-4140-BAR"
  form: round bar
  size: "2.5 in dia x 0.90 in cut length"
```